An MCP tool that stands in for `Bash` gets the same auto mode check that `Bash` gets, a behavior that version 0.3.348 of the Claude Agent SDK for TypeScript introduced. The change covered the case in which an app swaps `Bash` for a tool from a Model Context Protocol server, and the mechanism that makes that swap is `toolAliases`.